`error.details.error_code` is the response body field that identifies errors specific to the Claude Tag Update Slack Workspace endpoint (`POST /v1/organizations/claude_tag/slack_workspaces/{id}`, beta, Claude API). Values such as `api_key_scope_missing` and `environment_not_found` appear there. The endpoint's own codes are not the only possible failures, because it can also return the Claude API's general HTTP errors.